A chess-coaching app needs every reply from Claude as a record with a move, an evaluation, and a tip, so the board can draw arrows. Today it asks for JSON in the prompt and picks the fields out with string matching.

The app holds its lessons in message threads, a Claude API beta (header `message-threads-2026-08-12`) that keeps the conversation on the server, through the SDK helper. The helper supports structured output, meaning replies in a declared format that the SDK parses. The format is supplied when the helper is created, and no later turn can alter it, so the record should cover every kind of reply in the lesson.

Getting the parsed value differs by language:

- **Python, TypeScript:** call `thread.parse(...)`.
- **C#:** create the helper with `client.Beta.Messages.Thread<T>(...)`.
- **Java:** create the helper with `thread(...)` and `outputConfig(MyClass.class)`.